**Tools are there, skills are not**

A connector or Model Context Protocol (MCP) server may show its tools in Claude Code while listing no skills. It may not serve skills to Claude Code at all, and for certain connectors Anthropic leaves skills off, so ask the provider. For a claude.ai connector, also check your Claude Code version. On anything older than v2.1.347, the fix is to update through the latest release channel to v2.1.347 or a newer version.